Who decides when the transcript of a session in the cloud goes away? By default the users do, with the organization's retention policy also in play for sessions that Claude starts from a chat. That answer covers Compliance API remote session transcripts other than Claude Tag. For Claude Tag transcripts, control sits with the organization, and deletion of the channel or Slack workspace takes the transcripts with it. No default retention period exists for either group.